Each cell that Claude runs with the code execution tool on the Claude API has 90 seconds to execute. For long-running work, it helps if Claude knows that limit and can plan its cells around it. The tool version that discloses the per-cell limit in its tool description is `code_execution_20260521`. It became available on June 11, 2026, and requests that use it need no beta header.